A misleading HTTP 404, showing up hours after a computer had been signed in to another claude.ai account or another organization, was the symptom that Claude Code 2.1.234 replaced on August 17, 2026. From that version, such a sign-in ended the running session within seconds and gave the reason. The sessions affected were those of Remote Control, which links a Claude Code session to phones and claude.ai/code.